**Reacting to pull request reviews only on request**

Priya maintains a shared design system and likes to read every review comment before anything is pushed in reply. In her Cowork project, Claude keeps picking the work back up as soon as a colleague comments.

Her organization deploys Claude Desktop with its own model provider, with the project coordinator on and the GitHub connector set up, so project threads follow the pull requests that they opened. To make them follow only when she asks, she opens **Settings**, chooses **Claude Code**, and turns off **Auto-fix pull requests**.

The switch can mislead someone who has never used it: it can show as off while threads still follow their pull requests. In that case Priya turns it on and then off again. Pull requests that a thread already follows stay followed until she asks Claude to stop.